# How to make Claude Code's tools available in Claude Desktop

Claude Code usually acts as a client of Model Context Protocol (MCP) servers, but it can also be a server that other applications connect to.

**Step 1: Know the command.** This command starts Claude Code as a stdio MCP server, meaning one that talks to its client over stdin and stdout:

```bash
claude mcp serve
```

Run in a terminal, it stays running while it waits for a client to connect.

**Step 2: Register the server.** Add this entry to `claude_desktop_config.json`:

```json
{
  "mcpServers": {
    "claude-code": {
      "type": "stdio",
      "command": "claude",
      "args": ["mcp", "serve"],
      "env": {}
    }
  }
}
```

**Step 3: Fix the path if the launch fails.** An error such as `spawn claude ENOENT` means the client could not locate the `claude` command. On macOS or Linux, print the executable's location:

```bash
which claude
```

Copy the printed path into the `command` field and leave the other fields as they are:

```json
{
  "mcpServers": {
    "claude-code": {
      "type": "stdio",
      "command": "/full/path/to/claude",
      "args": ["mcp", "serve"],
      "env": {}
    }
  }
}
```

**Warning.** The server does nothing beyond exposing Claude Code's tools to the MCP client. Asking the user to confirm individual tool calls is the client's job, so whichever application connects has to implement that confirmation itself.